A freelance developer named Tomasz is adding a colleague list to a client's Windows meeting app, so staff can work with their contacts and see their presence. He has searched the meeting service for a suitable controller and found nothing.

He is starting from the wrong root. According to the singleton hierarchy guide in the partner-built Zoom plugin (in Anthropic's knowledge-work-plugins repository), presence and contacts in the Zoom Windows Meeting SDK hang off `IAuthService`, not `IMeetingService`. The path takes two getter calls:

```
IAuthService → GetNotificationServiceHelper() → GetPresenceHelper()
```

In the guide's tree of singletons, `IAuthService` is a Level 1 service, `INotificationServiceHelper` sits at Level 2, and `IPresenceHelper` is at Level 3. If Tomasz later needs bulk contact operations, such as batch-inviting contacts, one more step down from `IPresenceHelper` reaches `IBatchRequestContactHelper` at Level 4, the maximum depth of the hierarchy.